A marketing copy tool has tuned its prompts for one model. After a backup model answers a turn, the team wants to get back to the preferred model if possible.

The tool uses message threads on the Claude API (beta, header `message-threads-2026-08-12`), which store a conversation for a single model and don't store turns written by a server-side fallback model. One way to restart is to send the full conversation in a new create request with `model`, `fallbacks` and all other parameters unchanged, keeping the `server-side-fallback-2026-07-01` header. The SDK thread helper takes this approach.

If the requested model answers, the API stores the new thread and the tool can continue from it. If a fallback model answers again, the tool repeats the full create request next turn. Sticky routing, which might send such requests straight to the fallback model, can mean uploading the whole conversation on every turn.